User research, support data, metrics or customer feedback should back up the description of any problem that a feature claims to solve. That description takes 2-3 sentences, and the same passage identifies who has the problem, how often, and what leaving it unsolved costs, whether user pain, business impact or competitive risk. This is the guidance for a PRD (product requirements document) Problem Statement given by write-spec, a skill in Anthropic's product-management plugin.